MCP tunnels on Claude Enterprise, which connect Claude to MCP servers in a private network, are obtained through Anthropic: an organization contacts its Anthropic account team to get access. Anthropic's changelog also states one exclusion. Tunnels are not available for HIPAA-ready organizations, even though the feature is generally available on Claude Enterprise.